Once an instruction has been inserted between turns of a Claude API conversation, the way to keep thinking valid is to resend it at the same spot with the same wording on every later request. Handled like this, it causes no failure in preserved thinking's prefix check, the comparison of everything before a replayed thinking block. The rule of same place and verbatim replay covers mid-conversation `role: "system"` messages as well as cleared turn-scoped messages.